**Why one Windows device can use two SSH clients**

A Windows device may connect to a newly added SSH host through OpenSSH while its older hosts keep connecting through the built-in SSH client of Claude Desktop. That split is the default behavior in Claude Desktop 4.16336.0 or later, where only hosts that are new to the device go to the OpenSSH client. If every host on a Windows device defaults to the built-in client, including new ones, that matches the default of releases earlier than 4.16336.0.